**Mapping a Claude request for a cloud platform**

To fit a cloud platform's protocol, a Claude SDK puts `anthropic_version` and `anthropic_beta` in the request body and places `model` in the URL. Anthropic's shared SDK rules classify that step as mapping and do not regard it as rewriting the request. Since every client for a platform does its own credential resolution and request translation, the rules treat the platform clients as copies.